**Q: I've managed GA4 properties for years. Which part of Google Analytics by Markifact handles the real analytics work, and does it reach custom metrics and data streams?**

That is the job of the `google-analytics` skill, one of two skills in the Google Analytics by Markifact plugin for Claude. Its description says it is for working with Google Analytics 4 (GA4) through Markifact. On the reporting side, it is meant for GA4 reports, funnels, real-time data and tracking audits. On the configuration side, its uses include changes to key events, custom dimensions and metrics, audiences and data streams, so both items you asked about are named. The plugin's marketplace listing says that every change waits for your approval.